Traditional access controls fail against an AI agent that never steps outside its granted permissions, Anthropic argues in "Zero Trust for AI Agents." An attacker can manipulate an agent into putting its authorized tools to malicious use without needing any privilege beyond those the agent already holds. The guide discusses this under the heading of tool and resource misuse, one of the current threats to agentic systems.